**Scoring variants with no, partial or complete analysis**

A score is never imputed for a variant that lacks analysis when others have it: only the analyzed variants are scored, and the gap is reported. If no variant has been analyzed, a scored comparison is still produced, but labeled clearly as judgment-based, not analysis-based. With complete analysis, scoring proceeds normally and every result is cited to its source. The claude-for-manufacturing variant manifest contract sets these three behaviors for `trade-study-report`, keyed to whether `analysis_results` appears on some rows, none or all.